A data platform administrator reads to the end of the output from the process that runs her team's Claude Code cloud sessions. It simply stops, with no complaint of any kind, and the process is gone.

The silence is a clue. In a Claude Code self-hosted environment (public beta on Team and Enterprise plans), a runner that can't start prints a line saying why before it exits: one containing `[runner:fatal]` for most causes, or one beginning with `error:` for some. A runner that the host kills prints neither line.

When the output ends with no `[runner:fatal]` line and no `error:` line, she should check whether the host or her orchestrator stopped the process, for example for exceeding a memory limit. Because an `error:` line is printed before the `--log-file` file opens, she should confirm its absence in the terminal or container logs.